Email attachments arrive at a translation agency's intake service as raw bytes. To get a PDF to Claude, the Rust code writes those bytes to a scratch file, uploads from that path and then cleans up. The scratch directory keeps filling with leftovers whenever the cleanup is skipped.

The detour through disk can go. For the Files API, the Anthropic Rust SDK provides `Upload::from_bytes`, which builds an upload from contents already held in memory. It takes the bytes first and a filename second. The media type is then set with the same `content_type()` call that path-based uploads use:

```rust
use anthropic::Upload;

let upload = Upload::from_bytes(bytes, "report.pdf").content_type("application/pdf");
let file = client.files().upload(upload).await?;
```

The returned `file.id` is what a later message refers to, and the scratch directory is no longer involved.